An operations engineer runs an Agent SDK job under a shared build account that has collected its own hooks and MCP servers over time. She already set `settingSources: ["user"]` to skip each repository's configuration, yet the account's hooks keep firing inside those repositories.

That is expected, since `["user"]` keeps the user-level hooks and MCP servers of the account that runs the process. To skip those as well, she passes an empty list, `settingSources: []`.

Two conditions apply. Some inputs, such as managed policy settings, still load, because `settingSources` doesn't control them. In the Python SDK, where the option is `setting_sources`, an empty list takes effect only from a certain release onward, so a Python job needs its installed release checked first. Claude can still read and act in the directory under either value.